**Is editing the model ID enough to route Claude through one geography?**

Editing the ID covers only half of the job on Bedrock's `bedrock-runtime` endpoint. The client also has to call an AWS region that falls under the new prefix, so an `au.` ID is paired with a region such as `ap-southeast-2`. The prefix itself cannot be picked freely either, because the chosen Claude model has to take it in place of `global.`. A supported regional prefix together with a covered AWS region is what puts a request on a regional endpoint, also called CRIS.